# Worked example: reading the response from Enable API Key

An administrator calls the Claude API's Enable API Key endpoint (`POST /v1/organizations/api_keys/{api_key_id}/enable`) for a disabled key and gets HTTP 200. The body is an `APIKey` object. This is Anthropic's example of it:

```json
{
  "id": "apikey_01BcDeFgHjKmNpQrStUvWxYz",
  "created_at": "2024-10-30T23:58:27.427722Z",
  "created_by": {
    "id": "user_01WxYzAbCdEfGhJkMnPqRsTu",
    "type": "user"
  },
  "expires_at": "2024-10-30T23:58:27.427722Z",
  "key_type": "user",
  "name": "Developer Key",
  "partial_key_hint": "sk-ant-api03-R2D...igAA",
  "principal": {
    "type": "user_actor",
    "user_id": "user_01WxYzAbCdEfGhJkMnPqRsTu"
  },
  "scope": {
    "type": "workspace",
    "workspace_id": "wrkspc_01AbCdEfGhJkLmNpQrStUvWx"
  },
  "status": "active",
  "type": "api_key"
}
```

Start with the last two fields. `type` is `api_key`, and `status` is `active`, the state that the call was meant to produce.

Next, identify the key. Its `id` begins with `apikey_`, its `name` is `Developer Key`, and its `key_type` is `user`. The `partial_key_hint` field gives a shortened form of the key, `sk-ant-api03-R2D...igAA`, with an ellipsis between the first and last characters.

Three of the fields are nested objects, and each has a `type` of its own. In `created_by`, the type is `user` and the identifier sits under `id`. In `principal`, the type is `user_actor` and the identifier sits under `user_id`; both identifiers begin with `user_`. In `scope`, the type is `workspace`, and `workspace_id` begins with `wrkspc_`. Code that parses this example has to use the right property name for each object, since `created_by.id` and `principal.user_id` are spelled differently.

The remaining two fields, `created_at` and `expires_at`, hold timestamps. In total the example has eleven top-level fields.